Many tasks have two halves: collecting information or acting on websites, and then producing a finished document from the results. One conversation with Claude can cover both halves. The browser half goes to Claude in Chrome, which gathers the information and performs the actions, and the results return to Claude Cowork, where Claude assembles the deliverable. Pairing Claude in Chrome with Cowork suits work that starts on the web and ends in a summary or brief.